**Q: Our sandbox image pins `ant` 1.32.0 and we're about to turn on memory stores. We don't pass the environment key in. Is that version enough?**

Not for memory stores. A Claude Managed Agents worker (beta) in a self-hosted sandbox can run on the work item's secret alone, the per-session credential, starting with `ant` CLI 1.32.0. Using memory stores raises the CLI minimum to 1.33.0, so upgrade the image.

If you move to an SDK worker inside the sandbox, these are the earliest versions that run with only the secret and no environment key:

- Python SDK 1.5.0
- TypeScript SDK 0.125.0
- Go SDK 1.72.0

Later versions work too. An older worker exits with an error and runs no tool calls.